An accounting practice wants to finish wiring up automated releases for its expense-sorting plugin today, but the chosen version is blocked by its check. The developer needs a different candidate.

For release pipeline setup with Claude Platform's Plugins API, he takes the first case that fits:

1. Another stored version has the content he wants served. He repeats **Check the scan of the version you want served** for it.
2. The plugin is not pinned, and the content scan does not withhold its served version (the one members get). He completes the setup with that version, then uploads the new one through the steps for each new build.
3. Otherwise, he uploads a new version and repeats the check step for it.

If the third case yields the same result and he has nothing more to change in the files, he stops uploading and contacts support.